**My team writes mostly Go and Rust, with PostgreSQL and Docker underneath, and a colleague told me Dash has docs for all of those. Before I add the Dash plugin to Claude, was she correct?**

She was. According to its Claude marketplace listing, Dash, the macOS API documentation browser, supports 200+ docsets (sets of documentation), and Go, Rust, PostgreSQL and Docker are all among those it names. The listing also names Swift, Python, JavaScript, TypeScript, React, Node.js, Ruby, Java, C++, Django and Ruby on Rails, and it adds "and many more", so those fifteen are examples rather than the complete catalog. To see which docsets are installed in your own Dash library, the plugin provides the `list_installed_docsets` tool.